Explicit acceptance is the condition for applying any tradeoff lever in Claude API cost work. Tradeoff levers are the changes that save money by giving up quality: budgets, effort, model choice and multi-model architectures. Each is presented with its measured quality cost next to the saving, and it goes into effect only after the person responsible for the project says yes. The rule keeps accuracy from being traded for a lower bill silently.